Input cost for a Claude agent that thinks between tool calls has a line item that estimates can miss: the thinking from earlier requests of the same turn. On the Claude API a tool loop is one assistant turn, and thinking produced along the way remains in the context while that turn continues, on every model. An estimate therefore counts the first request's thinking in the input of the second request, and the thinking of both in the input of the third. Some requests add no thinking, because Claude determines the need again each time.